**Citations, thinking and web search in the Anthropic TypeScript SDK**

Citations were added to the Anthropic TypeScript SDK (anthropic-sdk-typescript) in version 0.36.0, released on 2025-01-23. Version 0.37.0, released on 2025-02-24, added the claude-3.7 model together with support for thinking. Web search capabilities for the Claude API were added in version 0.41.0, which was released on 2025-05-07.